`multi_file_format=zip` is a setting on the Download Code Artifact Version Content endpoint of Anthropic's Compliance API, which streams one version of an Artifact (a page, site or document) from this route:

```
GET /v1/compliance/apps/code/artifacts/{artifact_id}/versions/{version_id}
```

With the setting, a version that has more than one file comes back as a ZIP archive of its files. Claude Docs and Claude Sheets are the exception: it does not apply to an Artifact whose `artifact_type` is `claude_docs` or `claude_sheets`.